Three status tags label the changes in a Claude API cost-optimization report from `/claude-api cost-optimize`: "applied and measured", "proposed", and "needs an eval". Every diff carries one of them. A change tagged "applied and measured" is one for which the user approved measurement runs, and it reports expected versus measured cost per task together with whether the pass rate held.